`tunnel-connect` holds the connect token in a Helm install of a Claude Enterprise MCP tunnel, and it is one of five possible Secrets. The others are `mcp-tunnel` (CA and server certificate, stored by setup), `tunnel-setup` (setup token), `tunnel-ca` (your own CA) and `tunnel-tls` (your own server certificate). During removal, list them, then edit the delete command to name each one found:

```bash
kubectl -n mcp-tunnel get secrets
kubectl -n mcp-tunnel delete secret mcp-tunnel tunnel-connect
```

A name changes when a connect token or your own CA is replaced.